# Questions and answers: Next.js with Yarn in the Claude Desktop preview

**What configuration runs a Next.js app with Yarn on port 3000?**

Put this in `.claude/launch.json`, the file that the Claude Desktop Code tab uses to define preview servers:

```json
{
  "version": "0.0.1",
  "configurations": [
    {
      "name": "web",
      "runtimeExecutable": "yarn",
      "runtimeArgs": ["dev"],
      "port": 3000
    }
  ]
}
```

`runtimeExecutable` is the package manager command and `runtimeArgs` holds its arguments, so the entry runs `yarn dev`.

**The entry has no `autoPort` field. What happens if port 3000 is taken?**

In Claude Desktop v2.37337.0 and later, leaving this port-conflict setting out usually gives the server the next free port. This entry already meets two of the three conditions for the exception, though: it starts through a `yarn` script (`npm`, `pnpm` and `bun` scripts count too), and it passes no port in `runtimeArgs`. If the `dev` script also hardcodes port 3000, or Claude can't inspect the script, the server stays stopped.

**How is a stopped server recovered?**

There are three remedies. Release port 3000 from whatever holds it, delete the hardcoded port from the `dev` script, or change `port` in the entry so that it matches the script.

**Would `"autoPort": true` solve it?**

Only for a script that reads `PORT`, the environment variable carrying the port assigned to the server. For a script that doesn't read it, use one of the three remedies above.